`messages.batches.create()` in the Anthropic Python SDK v1 treats deprecated parameters more leniently than the other message methods. The keys `temperature`, `top_p`, `top_k` and `output_format` were removed from the per-request `params` of a batch, yet only a type checker notices when one is present. At runtime the SDK still forwards the key, whereas methods such as `beta.messages.create()` raise a `TypeError` for these parameters.